**Where the workspace ID for a session link comes from**

Code that prints an Anthropic Console link for a Claude Managed Agents session cannot read the workspace from the session response, because no such field is returned. Dropping the workspace is also impossible, since the Console lacks a workspace-agnostic route to sessions. Two options remain: read the ID from the Console URL bar, or store it in configuration alongside the API key. That ID, for the key's own workspace, fills `{workspace}` in `https://platform.claude.com/workspaces/{workspace}/agents/sessions/{session_id}`. Only keys in the organization's Default workspace may put `default` there.